Output speed sometimes matters more to an application than token cost, for example when a person is waiting for a long answer to finish. An organization verified to use Claude Mythos 5.2 can get faster output from that model in its Messages API requests without switching to a different model. The cost is premium pricing. The Claude Platform feature that provides this is fast mode.